FORMS.md in the research-agent pdf skill (anthropics/claude-agent-sdk-demos) describes where the input area falls in common layouts of non-fillable PDF forms:

- Label inside box: the area is to the right of the label and extends to the edge of the box.
- Label before line: it is above the line and includes the line's entire width.
- Label under line: it is likewise above the line across its entire width. This layout is common for signature and date fields.
- Label above line: it extends from the bottom of the label to the line and includes the line's entire width.